While reviewing a colleague's pull request for a webinar archive, a tech lead asks what happens when a Zoom recording transfer uses up all of its quick retries and still fails. Is the file simply dropped?

In the Recording Download Pipeline example from the partner-built Zoom plugin (anthropics/knowledge-work-plugins repository), retries exist at two levels. The inner level is the `downloadWithRetry` function, which wraps the Zoom download and S3 upload in the `async-retry` package with `retries: 3`. The outer level belongs to Bull, the Redis-backed job queue that the example uses. Each recording job is added with `attempts: 3` and a `backoff` whose `type` is `'exponential'` and whose `delay` is `5000`. These job-level retries sit on top of the inner ones and are set when the job joins the queue:

```javascript
await recordingQueue.add(
  { file, meetingUuid: uuid, topic },
  { attempts: 3, backoff: { type: 'exponential', delay: 5000 }}
);
```